### `totalTokens`, `maxTokens`, `rawMaxTokens` and `percentage` (TypeScript Agent SDK)

`totalTokens` in the TypeScript Agent SDK's `getContextUsage()` response is the session's current context usage. `maxTokens` is the window that this usage is measured against: the model's context window, or the lower auto-compaction window when one applies. `rawMaxTokens` carries the same value as `maxTokens`. `percentage` expresses `totalTokens` as a rounded percentage of that window.

```typescript
// q is the Query object that query() returned
const usage = await q.getContextUsage();
console.log(`${usage.totalTokens} / ${usage.maxTokens} (${usage.percentage}%)`);
```